The BrowserStack plugin for Claude lists seven tools for builds and debugging. Four start with fetch: `fetchRCA`, `fetchBuildInsights`, `fetchAutomationScreenshots` and `fetchSelfHealedSelectors`. The others are `getFailureLogs`, `getBuildId` and `listBuildId`. One more entry in the plugin's tools list, `help-asset-upload`, is written with hyphens, unlike the camelCase names around it.